**Q: What does the `github_repository` resource in Claude Managed Agents need from me, and does mounting it let the agent open PRs?**

The resource places a repository on disk for the agent. You must give it the repository URL. Two fields are optional: `mount_path` and `checkout`. The token comes later, at session setup, as the `authorization_token` for each repo mount.

Mounting alone doesn't allow PR creation, because a `github_repository` mount is filesystem-only. Add the GitHub MCP server as well. The agent then edits files in the mount, pushes a branch with `bash`, and opens the pull request through the MCP `create_pull_request` tool. That MCP server needs its own credential stored in a vault at session setup.